**Asking the cluster what it would refuse**

A refused object would halt `install-agent-sandbox.sh --replace` midway, so anyone replacing the Agent Sandbox controller for Claude Managed Agents sandboxes should skip the flag if a dry run shows one. Two outputs are harmless: lines starting with `Warning: failed to migrate`, and, following an interrupted first run, an error that the namespace was not found. The test makes no changes:

```sh
kubectl --context CONTEXT apply --server-side --dry-run=server -f dry-run.yaml
```

Its input is the manifest from the address in `--help`, with the controller image swapped for the digest-carrying one shown there (or your `--image` copy, `@`, and that digest), saved as `dry-run.yaml`.